**Preventing the connection instead of hiding the tools**

Permission deny rules such as `mcp__claude-code-remote` take Claude Code Remote's tools away from Claude. An operator of a Claude Code self-hosted environment (public beta, Team and Enterprise plans) may want something different: for Anthropic's built-in MCP server never to connect. That calls for the bare server names, with no `mcp__` in front: `Claude_Code_Remote`, `claude-code-remote` and `bf7c680d-5fdc-5ef4-b4a0-abadb619bf0a`. All three are needed because the registered name varies with how the session was created. List them as `serverName` entries under `deniedMcpServers`.